**I'm updating our cost spreadsheet. What numbers go in the Opus 5.5 and Fable 5.2 columns, standard and fast?**

All figures are USD per million tokens, with fast mode at Claude API prices:

| | Claude Opus 5.5 | Claude Fable 5.2 |
|---|---|---|
| Standard input | $4 | $8 |
| Standard output | $20 | $40 |
| Fast mode input | $8 | $16 |
| Fast mode output | $40 | $80 |
| Prompt cache reads | $0.20 | $0.20 |

Input and output tokens cost twice as much on Claude Fable 5.2, both at standard speed and in fast mode (`speed: "fast"`). Prompt cache reads are the exception, with the same price on these two models. Cache read prices differ by model, so don't copy $0.20 into other columns without checking.